**Reaching a personal computer from the web, mobile, or a scheduled task**

A member who starts in Claude Mobile, Claude on the web, or a scheduled task and needs the files, apps, or browser on their own computer depends on one Enterprise custom role capability: Computer access. The same capability covers unified Claude chats (chat and Cowork combined) that connect to the user's machine. Turning it off leaves sessions run from Claude Desktop on that same computer untouched. Anyone aiming to restrict Claude Code remote control has to change that capability separately.